Junie, the coding agent integrated into JetBrains IDEs, brings several advantages to daily development, according to Anthropic's JetBrains case study. On new projects it can help minimize "blank page syndrome," the uncertainty about where to begin, by generating initial scaffolding. For routine tasks it automates repetitive work across multiple files. For testing, it automatically writes, runs and corrects tests.